Keeping your endpoint and credentials untouched during a hosting change for Claude in Microsoft Foundry depends on one decision. For example, when moving Claude Haiku 5.5 from Hosted on Anthropic to Hosted on Azure, placing the new deployment alongside the old one leaves the URL and authentication as they were, while the deployment name sent in `model` still has to change. Putting it somewhere new obliges you to update the application's endpoint and credentials as well. The deciding factor is whether the new deployment shares the same Foundry resource.